**`/usr/bin/ssh` as configuration reader for Claude Desktop on a Mac**

`/usr/bin/ssh` is the system `ssh` program, and Claude Desktop runs it on a Mac to read the user's SSH configuration for SSH remote sessions. In this role, the program doesn't make a connection. The behavior applies while `sshClientPath`, the setting that pins an OpenSSH installation, is unset.